The security operations lead at an investment firm has an alert queue her analysts struggle to clear, and a calendar of defensive exercises coming up. She asks whether Claude has any place in her group or belongs only to developers. Anthropic's guide "The AI investment firm" gives security teams two uses. They work with Claude in red-team, blue-team, and purple-team exercises. Separately, agents enrich and triage alerts for the security operations team. The guide places both under working with Claude across the software lifecycle, alongside Claude writing code and tests, reviewing changes, and checking them for security issues. For her queue, the use to look at is agent-based enrichment and triage of alerts.